Lead Follow-Up for GoHighLevel is not limited to following up with leads, according to its listing in the Claude marketplace. The listing says the plugin gives access to all MakeBox tools for GoHighLevel: more than 700 actions covering contacts, conversations, calendars, deals, workflows, invoices, emails, social posts and more.